**Will my agents' files survive if I take a running install offline?**

They will not. On an existing Kubernetes install of self-hosted Claude Managed Agents, blocking internet access erases each session's `/workspace` files for good, whether or not the session has ended. Work in this order:

1. Wait for running sessions to finish.
2. Copy the files that you want to keep.
3. Follow "Remove the sandboxes of earlier sessions" in the egress gateway's install steps.
4. Run `helm upgrade cma kubernetes/chart --namespace cma -f cma-values.yaml --wait`.

The change that the last command applies is the `egress` block with `mode: closed` in `cma-values.yaml`.